**When managed settings on an SSH host are ignored**

Hook policy placed on a remote machine may not take effect in a Claude Desktop SSH session if server-managed settings or a Claude Code MDM policy are also in play. Claude Code's default is to pick a single managed source by rank, and most keys from lower-ranked sources are then disregarded. To have all sources applied, add `managedSourcesBehavior` to your top-ranked source:

```json
{
  "managedSourcesBehavior": "merge"
}
```

Repeat the key in the machine's MDM policy when one exists, since some sessions can run without the server-managed settings.